Rafael's insurance-software team uses Claude Code through Amazon Bedrock because the rest of its infrastructure is already on AWS. He has been asked to hold developers to two model families and isn't sure where the rule belongs.

The rule is the `availableModels` allowlist, which restricts the models users can select. For Claude Code sessions on third-party providers, administrators should deliver it through MDM or managed settings files, meaning settings deployed to the machines where the sessions run. This guidance covers providers such as Amazon Bedrock, Google Cloud's Agent Platform, Microsoft Foundry and Claude Platform on AWS.

Rafael would deploy a managed settings file with this content, or push the same setting through MDM:

```json
{
  "availableModels": ["sonnet", "haiku"]
}
```

If a sister team reaches Claude through Microsoft Foundry instead, the same delivery method applies to its sessions.